No credential travels from Claude Desktop to the remote machine when a launcher on that machine starts the SSH Code session, so the host has to supply its own for Claude Models on Google Cloud (Anthropic managed). The admin places a credentials file on a trusted host and makes the launcher point `GOOGLE_APPLICATION_CREDENTIALS` at the file's path. Organizations still on a Claude Desktop version older than 20.12914.0 have one alternative to the launcher for SSH sessions with this provider, which is a helper script on the user's device.